Amara reviews her teammates' Claude Code shortcuts before they are shared. One of them takes typed input and runs shell commands, and she wants its author to write down which precautions were taken so that later editors can see them.

The sample maintenance notes in the command-development skill, part of the plugin-dev plugin, include a heading for this. Inside an HTML comment in the slash command file, SECURITY CONSIDERATIONS records three practices:

```markdown
SECURITY CONSIDERATIONS:
  - Validates all inputs to prevent injection
  - Uses allowed-tools to limit Bash access
  - No credentials in command file
```

The first line says that all inputs are validated to prevent injection. The second refers to `allowed-tools`, a field in the command's YAML frontmatter; the skill's command template shows it as `allowed-tools: Read, Bash(git:*)`. The third says that credentials stay out of the file. Amara asks the author to add this block, then checks each line against the command.